Removing an Owner, or changing an Owner's role, from the Members page of a Claude Enterprise organization is something only another Owner, a Primary Owner, or a member with Owner access can do. Ordinary custom role admin permissions have no power to assign or take away the built-in Owner, Admin, and Primary Owner roles. The one custom role permission that can assign or take away Owner and Admin, though not Primary Owner, is Owner access (beta).